When Anthropic wants detailed user research interviews conducted automatically and at scale, it has a tool built for that purpose. Claude powers the tool, which Anthropic classes as a research survey tool and runs on Claude Free, Pro and Max. Its name is Anthropic Interviewer.